One tool is all that the Claude marketplace lists for the WeTransfer plugin, which lets a user send files from a conversation via WeTransfer as a shareable link or as an email to recipients. That single tool is named `send_files`, written in lowercase with an underscore between the two words.